**I signed in to the Claude for Government website and can't find the chat box. Where do I type my prompts?**

The Claude for Government web portal isn't where you chat with Claude. You use Claude itself in a Claude app, such as Claude Desktop, so open the app to start a conversation. In the web portal, your account pages let you check your account details, your usage limits, and your active sessions. To get back to the portal later, open a browser, enter your agency's Claude for Government address followed by `/gateway`, and sign in.